# Troubleshooting Claude Tag: a file Claude generated earlier in the thread is gone

**Symptom.** You asked Claude Tag, which is Claude in Slack, to generate a file in a channel thread. You came back later, replied in the same thread, and the file no longer exists, although the conversation is intact.

**Cause.** Claude Tag sessions run in ephemeral sandboxes, on the same infrastructure that runs Claude Code on the web, and every Slack thread gets a sandbox of its own. Once a thread goes quiet, its sandbox is released. Your later reply built a fresh sandbox, and files that existed only inside the old one didn't carry over.

**What survived the release and rebuild**

| Item | Survives? |
| :- | :- |
| The thread and its visible work | Yes |
| Anything pushed to a branch | Yes |
| Anything opened as a pull request | Yes |
| Anything posted into Slack | Yes |
| Files that lived only in the sandbox | No |

**Fix.** Check whether the output was pushed to a branch, opened as a pull request or posted in Slack. If it was none of these, ask Claude to generate it again.

**Prevention.** When you want to keep a generated file, ask Claude to push it to a branch or post it in the thread.

**A related misreading.** A released sandbox doesn't mean that nothing about the session is stored. Claude Tag retains channel memory and session transcripts, and that retention is the reason Claude Tag isn't available to organizations with Zero Data Retention (ZDR) enabled.